**Earlier turns, system prompt, and tools: fixed when thinking blocks return to Claude Sonnet 5.6**

Earlier turns, the system prompt, and the tools must all stay unchanged in Messages API code that sends thinking blocks back to Claude Sonnet 5.6. The rule applies regardless of the model you migrate from. It also affects how the migration itself is rolled out from Claude Sonnet 5.5 or Claude Haiku 5.5: when a migration step alters the system prompt or the tools, apply that step in new conversations.